Lining up timestamps across systems and defining shift boundaries are the two highest-risk correctness issues in the Claude for Manufacturing plugin, according to the plugin's own documentation. Both are settled in exactly one place, a time interview followed by an offset self-check, and the answers are written to the site blocks and the `## Plant context` source clock table as `config-profile.md` directs. The procedure is laid out in `time-config.md`, a reference file of the plugin's `onboarding` skill in the anthropics/claude-plugins-official repository on GitHub.